**Q: I'm new to the Compliance API and just want to see some activity data from my terminal. What's the simplest command?**

This curl command lists compliance activities for the authenticated tenant:

```bash
curl https://api.anthropic.com/v1/compliance/activities \
    -H 'anthropic-version: 2026-10-21' \
    -H "Authorization: Bearer $ANTHROPIC_COMPLIANCE_API_KEY"
```

It sends a `GET` to `/v1/compliance/activities` with two headers: `anthropic-version` set to `2026-10-21`, and `Authorization` carrying your compliance API key. Set the `ANTHROPIC_COMPLIANCE_API_KEY` environment variable in your shell before running it. The tenant is your parent organization or, if your organization has no parent, the organization itself. A successful call returns status 200 with a paginated list of activities in `data`.